**Which model does Agentforce Vibes use for coding by default?**

Claude. Agentforce Vibes is Salesforce's own development environment, and Claude is the default coding model inside it, according to Anthropic's Salesforce case study, originally published Oct 26 2026. The study lists this in addition to Salesforce's use of Claude Code, which the company made the primary AI agent across its engineering organization. Claude therefore appears in Salesforce's software development story in two places: through Claude Code as the engineering agent, and as the default coding model within Agentforce Vibes.